**When Claude Code doesn't remember that you trusted a folder**

Trust accepted in a git repository is stored against the repository root, and trust accepted elsewhere is stored against the directory where you launched Claude Code. In one location the acceptance isn't stored: your home directory itself. You can say yes to the workspace trust dialog there, but no saved trust results from it.